Five pieces of information can travel in the headers of a Claude API request written by hand, without an SDK. The content type goes in `Content-Type`, the credential in `x-api-key` and the API version in `anthropic-version`. The last two depend on circumstances. A request that uses a beta feature lists that feature's ID in `anthropic-beta`. A request authenticated with a key scoped to the whole organization gives its workspace ID in `anthropic-workspace-id`, unless it is an Admin API request, which refuses that header.